# Worked example: testing a Claude Code plugin on a remote machine

Priya maintains a Claude Code plugin and works on a build server over SSH. Her session drew on four changes from Claude Code 2.1.269, released September 11, 2026.

She began by checking the version and reading the usage of the new eval command.

```bash
claude --version
claude plugin eval --help
```

`claude plugin eval` was new in that release. It ran a plugin's eval suite against Claude Code and gave scored, reproducible results in two forms, JSON and an HTML report. Priya planned to keep the JSON for comparing runs and to read the HTML report herself.

Next she opened a Claude Code session and pressed Shift+Enter. It worked because her terminal was foot. The release had improved keyboard handling over SSH and in unrecognized terminals, so that terminals answering the kitty keyboard query received Shift+Enter and Ctrl+Shift shortcuts. Alacritty 0.16+ was another such terminal.

While Claude worked, a tip in the spinner suggested a command, and she tried it.

```
/focus
```

The tip had been added in 2.1.269. The view showed only her prompt, a work summary of one line, and the response.

Last, she wanted to look at the available output styles.

```
/output-style
```

The command had been added as `/output-style [name]`, for listing output styles and switching among them. It was also available over Remote Control and in cloud and other headless sessions, so she could use the same command there later.